**Q: Our July 2026 report shows zero artifacts for Claude Code and Cowork. Did nobody make any?**

That zero doesn't tell you either way. In `GET /v1/organizations/analytics/users`, the `artifacts_created_count` fields under `claude_code_metrics.core_metrics` and under `cowork_metrics` are counted from 2026-08-17 and read 0 on earlier days.

From that date onward, an artifact counts once, on the day a Claude Code or Cowork session first saves it. Since each creation belongs to exactly one day, per-day counts never overlap, and the total in date-range mode (a request with `starting_date`) is the exact count of distinct creations in the window. The endpoint serves organizations on a Claude Enterprise plan and needs an API key with the `read:analytics` scope.